`ClaudeRunnerPollErrors` is a sample Prometheus alert, severity warning, for Claude Code self-hosted environments, a public beta on Team and Enterprise plans. It detects failing PollWork calls on a runner, the process that executes cloud sessions on your hosts. The rule fires when a pod's poll error rate over 5 minutes stays above zero for 2 minutes. It is a starting point that you can tune.

```yaml
- alert: ClaudeRunnerPollErrors
  expr: sum by (pod) (rate(claude_code_self_hosted_runner_poll_errors_total[5m])) > 0
  for: 2m
  labels: {severity: warning}
  annotations:
    summary: "Runner {{ $labels.pod }}: PollWork failing ({{ $value | humanize }}/s over 5m)"
```